A genealogy assistant pastes the same paragraph, "you are still in exhaustive mode," after every user turn, because its developer fears the setting will fade during a long family-tree session.

Anthropic's Python orchestration mode example, which keeps a session-level fan-out switch alive through mid-conversation system messages, uses three reminders on separate schedules instead:

- `MODE_ENTER`, the full text, goes out once, when the mode turns on.
- `MODE_REFRESH`, a single line, is repeated only after several user turns.
- `MODE_EXIT`, the exit notice, goes out once, when the mode turns off.

A constant sets the refresher's spacing:

```python
TURNS_BETWEEN_REFRESHERS = 10
```

The genealogy developer can drop the per-turn paragraph and count user turns. All three reminders need a model and platform that support mid-conversation system messages.